The Anthropic SDK takes care of both main differences between Claude Models on Google Cloud (Google managed) and the Messages API. The endpoint URL must name the model, so the SDK moves the caller's `model` value there. It also sets `anthropic_version`, choosing the API version that it uses with the Claude API.